**Q: Our platform team would love to show our own hints in the little tips that appear with Claude Code's spinner, but we don't want to lose Anthropic's. Is mixing them possible?**

Yes. The setting that controls this is `spinnerTipsOverride`, and Claude Code 2.1.247 extended it so that organizations can rotate their own tips alongside the built-in ones. That release added three things to the setting. The first is tip entries with the shape `{id, text, cooldownSessions, priority}`, so each tip carries those four fields. The other two additions are `tipsFile` and `label`. With these, your team's hints can join the rotation while the built-in tips continue to appear.